`auto` is a permission policy type in Claude Managed Agents under which the server evaluates every tool call itself. A call that the server judges safe is run. A high-risk call is denied. A call that it cannot judge is paused. The policy is written like this, and its recommended place is the `default_config` of the prebuilt toolset `agent_toolset_20260401`:

```
permission_policy: {type: auto}
```